**`agent` updates on a session are locked by open runs**

`agent` on a Claude Managed Agents (beta) session can't be updated while any workflow run (an execution of the agent's multi-agent program) is open, paused runs included. The update returns 400 with `error.details.error_code: "workflow_run_open"`, and other fields in the same request, such as `budget`, are rejected along with it. Either wait until every run has its `workflow_run.status_ended`, or ask the agent to stop its runs. Updates to the underlying agent are still accepted, and the session keeps its own copy.